Resent images and images nested in `tool_result` content both count toward Claude's 20-image threshold, past which a stricter per-image dimension limit applies to the whole API request. A lengthy chat or a computer use loop that returns screenshots can therefore cross the threshold on a turn that adds only one picture. Either of two measures stays under the limit on all platforms: resize so that neither dimension of any image exceeds 3,000 px, or hold the request to 20 or fewer image and document blocks.